**Checking that a plugin's MCP server and tools are present**

To confirm that a Claude Code plugin's Model Context Protocol (MCP) server has shown up, or to see which tools are currently available, a developer needs a view of every server, including those supplied by plugins. The plugin-dev plugin's mcp-integration skill points to one command for both checks, in its local testing steps and in its debugging advice: `/mcp`, run in Claude Code.